# Design note: a latency benchmark for Claude API agents

**Goal.** Find the fastest agent configuration that still meets an accuracy bar. The design mirrors the Claude Cookbook "Latency Optimization on the Claude API" (November 2, 2026), written for the `anthropic` Python SDK.

**The eval comes before the levers.** Speed is often bought with capability or cost, so each change needs a score on four axes: accuracy, time to first token (TTFT), time to last token (TTLT) and cost per task.

**Two kinds of evidence.** The cookbook's workload is an insurance desk agent with 154 tasks and eight simulated tools, five for lookups and three for recording an answer. Live demos can be rerun at will. A recorded sweep covers the tasks under 33 configurations of Claude Opus 5.5, Claude Sonnet 5.5 and Claude Haiku 5.5. Running the notebook top to bottom costs about $20 in API credits.

**Interleaved repeats.** The notebook's `compare()` function calls every variant 3 times by default and takes them in turn, so that no variant alone absorbs a change in load. It reports medians.

```python
for _ in range(repeats):
    for label, run in variants.items():
        runs[label].append(run())
```

**Controlled cache state.** A cold-cache measurement needs a prefix that prompt caching has never encountered. An unused tag goes first in the system prompt:

```python
system = f"({tag})\n\n{prompt}"
```

**Narrow retries.** Only `anthropic.APIStatusError`, `anthropic.APIConnectionError` and `httpx2.TransportError` qualify, with a 10-second gap between tries. Status codes from 400 to 428 are raised at once, while 429 and above and connection failures are tried again. The clock restarts on each attempt.

**Caveat.** Service conditions change, so results may not replicate between runs.